**5 MB and 2,000 characters: limits on denial logs in openshell-policy**

An agent pays nothing to trigger denied connections, and in the openshell-policy reference in anthropics/claude-quickstarts the denial log shares a disk with the ledger of decisions. Each session's denial file is therefore capped at 5 MB, and the final record written carries the mark `full`. Single lines have a bound too. Past 2,000 characters, only the beginning and the end are kept, which preserves the reason that the NVIDIA OpenShell supervisor writes at the end, and the record is marked `truncated`.